Seasonal staff at a tax-preparation software company are confirmed in early December but don't start until mid-January. The developer behind the hiring workflow planned to send their invitations to the Claude Console organization on the day the contracts are signed, then look for a setting to keep the invitations open longer.

No such setting exists. An organization invite expires 21 days after it is issued, and that period isn't configurable. A December invite would lapse before the first working day, so the workflow should schedule each one to go out fewer than 21 days before the person is expected to accept.

The Admin API manages invites programmatically. In a Claude Console organization, inviting a member is a sensitive action that by default accepts only an access token with the `org:admin` scope. Pending invites that are no longer needed should be deleted.